A math trivia app written in Ruby asks Claude for notable numbers, each with a field called `reason`. The name is vague: it could mean why the number was picked or why mathematicians care about it. The developer has been explaining the field in a paragraph of the prompt, far from its definition.

The Anthropic Ruby SDK has a place for that explanation. With Claude's structured outputs, a class inheriting from `Anthropic::BaseModel` defines the JSON schema that the response follows, and the `doc:` keyword attaches a description to an individual field:

```ruby
class FamousNumber < Anthropic::BaseModel
  required :value, Float
  optional :reason, String, doc: "why is this number mathematically significant?"
end
```

The `doc:` string comes after the field's name and type. It makes the generated schema more informative, because the meaning of `reason` is now stated on the field. The developer can move the explanation out of the prompt and keep it beside the declaration.